**What exactly are Agent Skills in Claude? I keep seeing the term and can't tell whether it means a model, a tool or a prompt.**

Agent Skills are modular capabilities that extend what Claude can do. A single Skill is a package with up to three kinds of material: instructions, metadata, and optional resources such as scripts and templates. The resources are optional, so a Skill does not have to ship any scripts or templates.

The defining behavior is that Claude uses a Skill automatically when it is relevant. You package the capability as its own module, make it available, and Claude draws on that package when a request calls for it.